**Q: Does Anthropic's single agent loop kit have a starting file for writing a skill?**

Yes. The GitHub repository anthropics/single-agent-loop-kit, a starter kit for moving a multi-agent system toward one agent loop that loads skills and tools on demand, keeps a skill template at `skill/templates/skill-template.md`. The file opens with YAML frontmatter holding `name` and `description` fields. A title section follows, and after it come three headed sections. In outline:

```markdown
---
name: short-kebab-case-name
description: What this covers and when to load it, in the words a user would use. One or two sentences. Must not sound like any other skill.
---

# Name

## How to do it

## Rules and why

## Reference
```

The kit is a reference implementation that is not maintained and does not accept contributions.